A trial turn through your model gateway, run under the same Azure identity that your servers will use, is the check to make before depending on Microsoft Entra ID tokens from a self-hosted Claude Managed Agents server. Keep in mind what such a token tells the gateway: it identifies the server's identity, never an individual. If the gateway has to know the person making the call, choose the `oauth_exchange` supplier. Otherwise, the supplier that issues these server-identity tokens is `azure`, set in `inference.credentials.supplier`.